**Q: Writing a test for our refusal-retry path. Safe to assert that a redeemed fallback credit token always credits more than zero tokens?**

That assertion would fail on valid responses. In fallback credit, the Claude Platform beta (header `fallback-credit-2026-07-01`) for retrying a refused request on a different model, redeeming the token doesn't promise a nonzero amount.

One case that yields zero is a prompt that the fallback model's cache already holds. The credit works by shifting tokens from `cache_creation_input_tokens` to `cache_read_input_tokens` in the retry's `usage`, and the amount shifted can be nothing at all. A test that has sent the same prompt to the fallback model earlier, leaving it cached there, can hit this case, so let the assertion accept zero.